Evan Magnussen of Garner Health tied the company's confidence in its Claude Code rollout to telemetry and standard workflows. In Anthropic's August 7, 2026 article "Running auto mode in production," the platform engineering manager said: "If we were to say, everyone go build your own workflows, and we have no telemetry, that would be very dangerous." He added: "Because we have the telemetry, because we've built out workflows that are relatively standard, we have much more confidence."